**Q: I keep pasting texts into Claude and then pasting its answers back into my notes. Is there a less clumsy way?**

There is. Claude connects to everyday tools and apps through the Model Context Protocol (MCP), an open standard for linking Claude to outside tools. Once you enable the connectors for Messages and Notes, Claude pulls context straight from those apps and saves its organized results back into them. You stop copying, pasting and hopping between windows.

For Messages and Apple Notes specifically, the connection comes from two extensions of Claude for Desktop on a Mac: "Read and Send iMessages" and "Read and Write Apple Notes". Install both from Extensions in the desktop app's Settings. Claude reads only the conversations you allow and saves to a connected app only when you grant permission.